**Project settings files and `autoMode`**

`.claude/settings.json` and `.claude/settings.local.json` are Claude Code's project settings files, and the auto mode classifier doesn't read the `autoMode` block from either of them. The reason is their location: both sit in the repo directory, so a checked-in repo or a build step could otherwise inject its own allow rules into the classifier that screens tool calls. If you have an `autoMode` block in `.claude/settings.local.json`, move it to `~/.claude/settings.json`.